**Approving a member's published skill or plugin in Claude**

A Team or Enterprise organization in Claude that requires review for publishing has an extra step after a member selects **Publish to org** on a skill or plugin: an Owner's approval. Giving it takes three actions, which are opening the member's request, selecting **Approve**, and confirming the choice. The request is located in **Organization settings > Requests**, or under the **Requests** tab for organizations that see a single **Plugins & skills** page.